**Trusted Devices and the `Sign in again to continue` card**

Trusted Devices can ask for a more recent sign-in, so it's the thing to look at when the Claude Desktop app shows the `Sign in again to continue` card in a Remote Control session. That differs from local, WSL, and SSH sessions in the Code tab, where the card means a new saved sign-in is needed. A message that starts with `Authentication required` is another case again, the Not logged in error.